**Get Compliance Group among the three group endpoints**

Get Compliance Group returns one group by ID in the Claude Compliance API. Two list endpoints accompany it. List Compliance Groups, `GET /v1/compliance/groups`, pages through role-based access control (RBAC) groups and groups provisioned through SCIM (System for Cross-domain Identity Management). List Compliance Group Members, `GET /v1/compliance/groups/{group_id}/members`, returns one group's members, so it is called once per group. Both lists, and the roles list too, accept the `limit` and `page` parameters of the organization users endpoint.